**Q: Autocomplete isn't helping me. Where in the Python SDK are the methods for Claude's Slack workspaces and channels? Is there a separate client class?**

Use the regular `anthropic.Anthropic()` client. The Claude Tag API, a beta for Claude Enterprise organizations, is found at `client.beta.organization.claude_tag`. From there, `slack_workspaces.list()` returns your connected workspaces and `slack_channels.create(...)` sets up a channel.

```python
import anthropic

client = anthropic.Anthropic()

workspaces = client.beta.organization.claude_tag.slack_workspaces.list()

channel = client.beta.organization.claude_tag.slack_channels.create(
    slack={"workspace_id": "T01ABCD2EFG", "channel_id": "C05HJKL6MNP"},
    settings={"instructions": "Keep answers brief."},
)
```

No key appears in the code because it's read from the `ANTHROPIC_API_KEY` environment variable; put your Enterprise Admin API key there. Keep in mind that `create` on a channel that's already set up replaces whichever settings you send.